A channel rule in Claude Tag applies a Bundle to channels by name. It has no effect on whether the Claude Tag API (beta, Claude Enterprise organizations only) can change the Bundle, and the same is true of attachments to channels, group direct messages, workspaces, or Slack defaults (Claude Tag's Slack page in claude.ai). The rule does affect deletion: in claude.ai, a Bundle that a channel rule applies can be deleted only by an organization owner.